A locksmith dispatch service is about to create a new Claude Platform workspace for its job-routing assistant. The developer intends to protect it with the company's own encryption key and must first decide how long the workspace retains data.

That choice determines whether the key can be attached at all. Customer-managed encryption keys (CMEK) attach to two kinds of workspace only:

- a workspace with **Standard data retention**, which is 30 days
- a workspace that uses Enterprise Frontier Safeguards (beta)

This limit is how CMEK affects zero data retention (ZDR): a workspace that fits neither description can't take a key. For the job-routing assistant, the developer should settle on Standard data retention or Enterprise Frontier Safeguards (beta) first and attach the key to that workspace.